A graduate student has just run the support-desk example from Anthropic's `anthropics/single-agent-loop-kit` repository and wants to set his scores beside the recorded ones. His run covers nineteen tasks, while the recorded 2026-10-08 run in `example-run/` was scored on twelve, so the totals are not like for like.

The fix is a flag on the kit's comparison script. He adds this to his `compare.py` command:

```
--skip-tag break-check
```

It works because of how the eval file `evals/golden.jsonl` is tagged. Tasks t01 to t12 cover each domain of the made-up Tamberwick Home support desk and were the whole eval at the time of the recorded run. Tasks t13 to t19 were added afterwards to notice a change breaking something, and they carry the `break-check` tag. Skipping that tag leaves the same twelve tasks that the 2026-10-08 run used.